**We've asked about zero data retention for Claude Opus 5.6 on Amazon Bedrock and haven't heard back. Which model should we call in the meantime?**

Use Claude Opus 5.5. If you need zero data retention, stay on it until your AWS or Anthropic account team confirms your account.

Moving early doesn't get you what you want. On an unconfirmed account, Claude Opus 5.6 runs only in a data retention mode that retains prompts and responses. With retention on, that data is kept, and with retention off, Bedrock rejects the requests. In practice, leave your model ID at an Opus 5.5 inference profile such as `global.anthropic.claude-opus-5-5`, and change it to `global.anthropic.claude-opus-5-6` only once the confirmation has arrived.